Each time an escape room's hint-and-props controller reconnects, it pops open locks that it already opened an hour ago, and occasionally it misses a fresh request altogether.

Two ordering rules from the Claude Managed Agents reference custom tool loop for Python (beta namespace, Python 3.11+, `anthropic` 2.19.0+) fix this. The live stream is opened before history is listed, so no event falls between the two. Tasks are then updated once, after the complete replay:

```python
sessions = AsyncAnthropic(max_retries=10).beta.sessions

async with await sessions.events.stream(session.id) as stream:
    async for event in sessions.events.list(session.id):
        track(event)
    update_tasks(group)
    async for event in stream:
        track(event)
        update_tasks(group)
```

`track` records tool calls and their states and skips processed events already seen. `update_tasks` starts approval prompts and tool runs in the task group `group`. Because it waits for the end of the history, a call whose result is already recorded counts as closed and is neither prompted nor run.